Dmitri is wiring his Go application's sign-up flow to Anthropic's API. He needs to create a record for a user, read it back, and change it later. While setting up request logging, he looks for a PUT or PATCH for the edit step and finds neither.

The beta `client.Beta.UserProfiles` methods in the Anthropic Go SDK handle these records, called user profiles:

- `New(ctx, anthropic.BetaUserProfileNewParams)` sends POST /v1/user_profiles.
- `Get(ctx, userProfileID, anthropic.BetaUserProfileGetParams)` sends GET /v1/user_profiles/{user_profile_id}.
- `Update(ctx, userProfileID, anthropic.BetaUserProfileUpdateParams)` sends POST /v1/user_profiles/{user_profile_id}.

An edit is therefore a POST too. The ID in the path is what tells an update apart from a creation in his logs. All three methods return `*anthropic.BetaUserProfile` and an `error`.

```go
// params is an anthropic.BetaUserProfileUpdateParams
profile, err := client.Beta.UserProfiles.Update(ctx, userProfileID, params)
```